**When to stop reading a Claude Managed Agents event stream**

An idle Claude Managed Agents session is not always a finished one. If the stop reason is `requires_action`, the session awaits custom-tool results and the loop must answer and continue. If the idle event has no stop reason, the Claude Cookbook's Python `run_gate_loop` for MongoDB Atlas fraud review skips it and reads on. The run is done when the stop reason has another type, with `end_turn` and `retries_exhausted` as examples, or when the session terminates. These cases arrive as `session.status_idle` and `session.status_terminated` events.

```python
def run_is_done(ev):
    if ev.type == "session.status_terminated":
        return True
    if ev.type == "session.status_idle":
        stop = getattr(ev, "stop_reason", None)
        return stop is not None and stop.type != "requires_action"
    return False
```